**Making an IAM role accept Claude's identity tokens**

For AWS to let Claude assume a role, the role must allow the action `sts:AssumeRoleWithWebIdentity` for the federated principal `arn:aws:iam::<account ID>:oidc-provider/identity.anthropic.com/agents`, in a single `Allow` statement under policy version `2012-10-17`. Two conditions go with it, and neither may be dropped: an exact match on the audience, and a pattern match on the subject using your Subject prefix from the console plus `*`.

```json
"Condition": {
  "StringEquals": {
    "identity.anthropic.com/agents:aud": "sts.amazonaws.com"
  },
  "StringLike": {
    "identity.anthropic.com/agents:sub": "wimse://identity.anthropic.com/org/<your organization ID>/agent/*"
  }
}
```

Together these pieces form the trust policy of a Claude Tag AWS role.